Marcus spent years running Google Search campaigns for a travel agency and has just been handed its X advertising. He plans to treat keywords exactly as he did before, and he assumes that targeting people who resemble a rival's followers will reach those followers. The `x-ads-audience-review` skill in the X Ads - Automations.app plugin, listed on the Claude marketplace, corrects both assumptions. Its instruction on keywords reads: "Use X keywords as signals, not Google Search query match types." Its instruction on look-alikes reads: "Treat follower look-alikes as similar audiences, not guaranteed followers." When Claude reviews Marcus's audiences with this read-only skill, it is told to apply both rules.